# Conversation history and reasoning continuity in Claude Fable 5.2

Adaptive thinking is always on in Claude Fable 5.2, and the model's reasoning travels through a conversation in thinking blocks. Two migration checks concern those blocks. One asks what precedes a block, and the other asks which model receives it.

## What came before the block

The API's prefix check tests whether anything ahead of a thinking block has changed since the model produced it: the `system` prompt, the `tools`, or any earlier message. On Claude Fable 5.2 and Claude Mythos 5.2, failing it yields a 400 error. The teams that need to investigate are those whose own code constructs the `messages` array. They can learn whether that code edits earlier turns by running the test in the prefix check section of the Claude Fable 5.2 and Claude Mythos 5.2 migration guide. Requests built by Claude Code, claude.ai, Claude Managed Agents or the Claude Agent SDK are unaffected.

## Who reads the block next

Most models cannot read a thinking block written by Claude Fable 5.2. Handing a conversation to another model can therefore cost it the reasoning accumulated so far. A switch back to Claude Fable 5.1, for instance, drops the blocks and raises no error. Any application with a router (logic that picks a model for a request) or a fallback (a retry on a different model) should go through its possible switches and establish which ones keep the reasoning.

## Starting points

Claude Fable 5.1 is not the only origin for this move. The same migration guide gives step-by-step instructions for code arriving from Claude Mythos 5.1 and from Claude Opus models, with either Claude Fable 5.2 or Claude Mythos 5.2 as the destination.